**Q: My retriever keeps pulling back chunks that have nothing to do with the question. Which number in the Claude Cookbook RAG guide captures that?**

Look at Precision. In the Claude Cookbook's retrieval augmented generation (RAG) guide, Precision is the proportion of retrieved chunks that are actually relevant, computed as |Retrieved ∩ Correct| / |Retrieved|. It asks how many of the chunks you fetched were correct ones.

If you retrieve three chunks and one is correct, Precision is 1/3. A low score means that many irrelevant chunks are coming back, which matches your symptom. A high score indicates an efficient system with few false positives. The guide's Python evaluation computes it per question, where `retrieved_links` lists the fetched chunks' links and `correct_links` is the set of expected ones:

```python
true_positives = len(set(retrieved_links) & correct_links)
precision = true_positives / len(retrieved_links) if retrieved_links else 0
```